`BetaCloudConfigParams::new().networking(...)` sets network access for Claude Managed Agents (beta) in the Rust SDK, and it belongs to the environment, as part of its cloud config. It is not where the web fetch and web search tools are turned on or off. Those switches sit on the agent, in its toolset, and are added through `.add_config(...)`.

```rust
// environment: network access
let cloud = BetaCloudConfigParams::new().networking(BetaLimitedNetworkParams::new());
// agent toolset: a web tool
let toolset = BetaManagedAgentsAgentToolset20260401Params::new()
    .add_config(BetaManagedAgentsWebFetchToolConfigParams::new().enabled(false));
```